After inheriting a gym's workout-planner codebase, a contractor is asked to move it to Claude Sonnet 5.6. She has been searching files by hand for anything that might stop working.

The `/claude-api` command lets Claude help with this. A read-only check comes first:

```text
/claude-api list what breaks moving to claude-sonnet-5-6. Don’t edit code.
```

Once she has reviewed the list, the migration itself is one line:

```text
/claude-api migrate this project to claude-sonnet-5-6
```

The project's prompts can be updated for the model too, limited to changes she approves:

```text
/claude-api update this project’s prompts for claude-sonnet-5-6. Only fix behavior that I confirm.
```

When the gym later wants a separate class-booking prototype, the same command starts from nothing:

```text
/claude-api build a small app that uses claude-sonnet-5-6
```

Each request names the model by its Claude API ID, `claude-sonnet-5-6`.